A backend developer, Tunde, funnels records from several systems into one queue. To avoid duplicates of Claude Academy course-progress records, he has been gluing the member's email and the course name together as a home-made key.

Records from List Academy Enrollments, the beta Claude API endpoint at `GET /v1/organizations/academy/enrollments`, already label and identify themselves. Each enrollment has `type` set to `academy_enrollment` and a tagged `id` that starts with `acen_`:

```json
{
  "id": "acen_01HXYZABCDEFGH",
  "type": "academy_enrollment"
}
```

The snippet shows only those two of the enrollment's fields. Tunde can route queue items by `type` and key them by `id`. The `acen_` prefix also tells an enrollment ID apart from a course ID, which starts with `acco_`.

Access requires a Claude Enterprise organization and an Admin API key with the `read:academy` scope. Claude Platform (Claude Console) organizations and organizations with HIPAA readiness enabled are excluded.